**A store left out of the create request**

Halfway through a Claude Managed Agents session, a developer notices that the team's conventions store was never connected. The running session cannot pick it up, because memory stores (beta), unlike file resources, attach only at session creation time. Detaching a store mid-session is unsupported as well. For the agent to have that persistent collection of documents, the developer creates a new session and lists the store in its `resources` array.